One request per question is how a Python script can get separate answers about a PDF stored in the Claude Files API. The question text changes from request to request, while the document reference, taken from the upload result `uploaded`, stays the same. Each request carries just one user message.

```python
questions = ["What is the termination clause?", "Summarize the payment schedule."]

for question in questions:
    response = client.messages.create(
        model="claude-opus-5-6",
        max_tokens=16000,
        messages=[{"role": "user", "content": [
            {"type": "text", "text": question},
            {"type": "document", "source": {"type": "file", "file_id": uploaded.id}},
        ]}],
    )
```

Two questions mean two calls to `client.messages.create` from the `for question in questions:` loop.